Ines distributes a lab automation tool, built on the TypeScript Agent SDK, to researchers with very different machines. Each "it won't open" email starts a long checklist.

Logging `startup_failure_reason` from the result message (Agent SDK v0.3.274 or later) replaces the checklist. She sets `CLAUDE_CODE_STARTUP_FAILURE_RESULTS` to `1` in the `env` option so Claude Code reports every reason. Five values describe the machine:

- `proxy_invalid`: a proxy setting isn't a complete URL.
- `temp_dir_unusable`: the per-user temporary directory is unsafe or couldn't be created.
- `cwd_unavailable`: the working directory was deleted, moved, or can't be read.
- `cli_version_too_old`: the Claude Code version is below the minimum Anthropic requires.
- `shell_tool_missing`: on Windows, Git Bash is missing, and PowerShell is missing or turned off with `CLAUDE_CODE_USE_POWERSHELL_TOOL`.

Her tool can map each value to its own instruction for the researcher.